Incognito chats in Claude Team and Enterprise organizations are temporary conversations that don't contribute to memory and aren't visible in members' chat histories. They are not hidden from the organization, however. Owners can still get them through organizational data exports, and they are subject to the organization's data retention policies, being retained for at least 30 days for safety purposes.